An operations director at an investment firm has one slide to tell forty associates and the IT team how to use Claude in Outlook responsibly. His draft says only "be careful".

Four recommended practices for Claude for Outlook fill the slide with specifics:

- Review drafted replies and invites before sending, and look hardest at the recipient lists.
- For high-stakes conversations, verify thread summaries against the source emails. Summaries come with per-email citations, which show what to check.
- Apply appropriate Microsoft 365 permissions and Conditional Access policies for the add-in.
- Maintain human oversight for anything that leaves the organization.

The first two are daily habits for the associates, such as confirming that a reply-all on a deal thread goes to the intended people. The third is a task he assigns to IT, and the fourth covers everyone.